**Q: New to Claude Code. The top of my session says "with low effort". Where does that come from, and how do I see what I've set?**

That text in the session header shows an effort level, the setting that trades token spend against capability. It comes from your own effort setting or from the model's default.

When you change the level, the footer also displays the new one for a moment. Don't read that as proof that the work in progress has switched over: Claude might still be working at the old level. In a terminal session, once `/effort` confirms a new level, it is the next message you send that runs at it. While Claude Code sends no effort level at all, neither the header nor the footer shows one.